Forty freight companies use a route-planning tool, and its developer tracks them under internal IDs such as `cust_2abc3def`. She wants each company's Claude organization to pay for its own requests and wonders how to represent the companies on Anthropic's side.

Linked billing, a beta feature of the Claude API, uses user profiles for this. A user profile is a record in her own organization that stands for one customer, and its ID tells Anthropic whom to bill. She creates one profile for each Claude organization that will link. Each create request sends a name and her own ID for the customer, in the `reference_id` field.

Suppose some of the freight companies already have profiles. For those, she skips creation and links the existing profile, provided it isn't archived. Linking leaves its ID and usage history unchanged.